After editing an agent's configuration file in the repository, a developer needs a way to sync the change with the Claude API. The same need arises in a CI pipeline that deploys environment definitions. Agents and environments are relatively static, so their definitions sit in `agents/` and `environments/`, with `claude-lock.json` beside them. Managing such resources is known as control-plane work, and the command that performs the sync, by hand or from CI, is `ant apply` in the Anthropic CLI.